**Glossary: six terms for cache diagnostics on Claude Platform**

Cache diagnostics is the Messages API feature that compares a request with the previous one to explain prompt cache misses. These terms recur when working with it.

**`previous_message_id`.** A field of the request's `diagnostics` object that holds the `id` of the earlier response to compare against. Only turns that send a real ID here, not `null`, can be analyzed with the next two signals.

**`diagnostics` (response field).** The answer to "did my request change since the previous one?"

**`usage.cache_read_input_tokens`.** The answer to "did the cache hit?" The two questions are separate, and reading both answers together shows where to look for a problem.

**Fingerprint.** What the API keeps to make the comparison possible: cryptographic hashes and token-count estimates, and nothing else. It is keyed by the response `id`, limited to your organization and workspace, and not put to any other use. A request without the `diagnostics` object leaves no fingerprint. Anthropic does not store the raw text of your prompts or of Claude's outputs for this feature. Fingerprints expire after a short period, so the requests you compare should be close together in time.

**Comparison horizon.** The depth limit of a comparison. In a very long conversation where the sole change sits deep in the message list, the response might report the type `unavailable` in place of a precise location.

**Eligible (qualified).** The feature's status for zero data retention (ZDR). Prompts and outputs are not stored, the fingerprint is retained briefly so that the next request can be compared, and restrictions apply to Covered Models. HIPAA status is a separate item, and cache diagnostics is not eligible for HIPAA.